A genomics lab runs nightly literature-digest jobs on an Azure VM Scale Set. The machines already have an Azure identity attached, and the developer needs to know where a job picks up proof of that identity to reach the Claude API.

For Workload Identity Federation (WIF), workloads on VMs and VM Scale Sets request their managed identity token from the Azure Instance Metadata Service (IMDS). This is the platform's local token endpoint, available once the identity is attached. The request uses:

- URL: `http://169.254.169.254/metadata/identity/oauth2/token`
- Header: `Metadata: true`
- Version: `api-version=2018-02-01`

IMDS returns a JSON Web Token (JWT) issued by Microsoft Entra ID for the machine's managed identity. The job exchanges it at Anthropic's `POST /v1/oauth/token` for an `sk-ant-oat01-...` access token and calls Claude. These IMDS values don't carry over to App Service, Functions, or Container Apps, where IMDS is not reachable.